# Troubleshooting: agent attempts end with `stop_reason: max_tokens`

**Symptom.** A coding agent built on the Claude Messages API fails many attempts with `stop_reason: max_tokens`, even though logs show that nearly all of its turns are short.

**Cause.** `max_tokens` limits the length of one response, and an agent attempt consists of many responses. A single long turn is enough to end the attempt. On Anthropic's internal repository-task benchmark, just 1.7% of Claude Fable 5.2's turns went past 16,384 tokens when the cap was higher. With the cap at 16,384, it ended 85% of that model's attempts.

**Fix.** Raise `max_tokens` to 64,000 for agentic work. If losing even one attempt is expensive, use the maximum, 128,000. Stream responses of that size, and record `stop_reason: max_tokens` as a failed attempt.

**What the fix did in testing.** Each model ran at its default effort, one attempt per task, with costs at list prices:

- Claude Opus 5.5 went from 25% of attempts cut off and 57.6% of tasks solved at 16,384 to none cut off and 75.6% solved at 64,000. A solved task cost $5.38 USD at both caps.
- Claude Fable 5.2 went from 85% cut off and 20.3% solved to 2% cut off and 77.4% solved. Cost per solved task fell from $27.96 USD to $24.42 USD.

Compare caps within each model, because the two were measured in separate runs.

**What rarely works.** Keeping the low cap and adding retries seldom helps. Most attempts retried at the same cap fail a second time. Retrying at a higher cap means paying for the discarded attempt as well as the new one.